Novel transcription factors that regulate skeletal lineages were discovered by one research team through an AI agent's analysis of massive single-cell datasets, according to an Anthropic customer case study. The agent was Biomni, which runs on Claude. Among its capabilities is automated analysis of large-scale scRNA-seq and scATAC-seq data taken together, with the aim of producing new hypotheses.